**Q: Halfway through a brief I mentioned another system we use, and it showed balances wildly different from the first one. What is alts-brief supposed to do with that?**

Two rules in the alts-brief skill of Anthropic's Claude for Financial Advisors plugin apply. First, the check on which system is the book of record isn't one-time: a system the advisor mentions mid-gathering counts too, and Claude is told to ask again before merging it in. Second, if two systems were pulled anyway and return the same household at figures orders of magnitude apart, the Magnitude-Conflict Convention applies. Claude names the conflict and excludes the outlier's figures from every table and total, and it does not quote them as evidence.